The `outside_counsel` and `internal_owners` blocks name the people attached to a matter in the `_log.yaml` row written by `/matter-intake`, a skill in the litigation-legal plugin of Anthropic's claude-for-legal repository. The first holds `firm`, `lead`, `email` and `engagement`; the second holds `business_lead`, `hr_partner` and `comms_contact`. These excerpts from the example row carry sample data:

```yaml
  outside_counsel:
    firm: "Wilson Sonsini"
    lead: "J. Reyes"
    email: "jreyes@wsgr.example.com"
    engagement: signed
```

```yaml
  internal_owners:
    business_lead: "Jane Smith"
    hr_partner: null
    comms_contact: null
```